`client.beta.sessions.threads` (Python and TypeScript) and `client.Beta.Sessions.Threads` (Go) manage session threads, the per-subagent event streams of multiagent sessions in Claude Managed Agents (beta). Each offers a list, a retrieve and an archive method. The archive method maps to ArchiveThread, `POST /v1/sessions/{session_id}/threads/{thread_id}/archive`.

```
Python / TypeScript                      Go
client.beta.sessions.threads.list        client.Beta.Sessions.Threads.List
client.beta.sessions.threads.retrieve    client.Beta.Sessions.Threads.Get
client.beta.sessions.threads.archive     client.Beta.Sessions.Threads.Archive
```